A Claude Code user looking for `scvi-tools`, `single-cell-rna-qc`, `nextflow-development` or `instrument-data-to-allotrope` will not find them among the available life sciences skills. All four were removed, a change reported in the README alongside the removal of MCP connector plugins. The marketplace that dropped them is the Life Sciences Marketplace for Claude Code, anthropics/life-sciences.